A freelance translator set up an organization on her own and is now handing the business to a partner. She tries to take her own user out of the organization, and the request fails with HTTP status 400.

Her call went to the Claude API's Remove User endpoint, `DELETE /v1/organizations/users/{user_id}`, which removes a member from the organization. In the response body, `error.details.error_code` has the value `cannot_remove_last_member`. Remove User returns this code with status 400 when the user named in the request is the organization's only member.

The fix is a matter of order. She needs to add another member, in her case the partner, before removing this one. Once the organization has a second member, she is no longer the only one and can send the DELETE request again.